**I click "Get it now" on the Claude for Outlook listing and just land on the same page again. Do I need to download it onto my laptop some other way?**

No, nothing needs to go onto the laptop. Outlook add-ins are installed on a mailbox, not on a device, so what matters is the account you are signed in with on the listing page. Sign in there with the same Microsoft account that you use in Outlook, then select "Get it now" again.

If the install still does not complete, your organization may restrict who can install Outlook add-ins. Ask your Microsoft 365 administrator either to assign you the My Marketplace Apps user role in Exchange Online or to deploy Claude for Outlook to the organization.